Claude Managed Agents memory stores mount at a fixed path on the sandbox filesystem. Two sessions on one unvirtualized machine would therefore read and overwrite each other's memories. The self-hosted sandboxes README in Anthropic's claude-quickstarts repository recommends one container per session as the way to run more than one session per host once memory is attached, and it points to the `docker-memory/` README for the mechanics.